**Questions that organization owners get about Claude skills (Team and Enterprise)**

Skills give Claude specialized knowledge and workflows. Several problems that members report trace back to settings an owner controls.

**How can skills be distributed in our organization?**
Owners can provision skills for all users through organization settings. Individuals can share skills with colleagues once an owner has enabled sharing, and they can publish skills to the organization once an owner has turned on publishing. On all plans other than Team and Enterprise, each person uploads skills to their own account.

**Why are a member's skills greyed out, or the Skills section not visible?**
Code execution may be disabled, and skills can't function without the code execution environment. For Team and Enterprise plans, the setting is in the "Policy" tab of Organization settings > Plugins & skills. People on Free, Pro, Max, and Ultra plans enable it themselves in Settings > Capabilities.

**Why can't a member create or upload a skill?**
The organization may have User-created skills turned off. On Enterprise plans with custom roles, another possibility is that the member's role doesn't include the Create skills capability. In both cases the member can still enable and use skills that an owner has provisioned.

**Why doesn't a group show up when a member shares a skill?**
Sharing with a group is limited to Enterprise plans and requires the Share with groups toggle. The group itself also needs its "Share resources with this group" visibility setting turned on, which an organization owner does.